Sellers on a vintage-guitar auction site upload a photo of the instrument and sometimes a PDF appraisal. The Ruby developer behind the listing assistant has both uploaded through the Claude Files API but is unsure how the request to Claude should tell them apart.

The pointer to the file looks the same in both cases: the source `{ type: "file", file_id: file.id }`, where `file` is what `client.files.upload` returned. The difference lies in the `type` of the content block around it, which is `"document"` for a document such as a PDF and `"image"` for an image.

```ruby
content = [
  { type: "document", source: { type: "file", file_id: appraisal.id } },
  { type: "image", source: { type: "file", file_id: photo.id } },
  { type: "text", text: "Draft a listing." }
]
```

That array becomes the user message's `content` in `client.messages.create`. The Anthropic Ruby SDK must be 1.64.0 or later to use `client.files` with no beta header.